A restaurant-reservation site's smoke test ran fine in the agent's sandbox until someone added "upgrade all dependencies first" to its instructions. Now the headless browser won't launch, and the error points to a missing browser build.

The upgrade replaced a matched pair. Claude Managed Agents (beta) cloud sandboxes come with Playwright, a browser automation library, for both Python and Node.js. The sandbox sets `PLAYWRIGHT_BROWSERS_PATH` to `/opt/pw-browsers`, so these packages find Chromium with no configuration. A different Playwright version looks for a browser build that is not present.

The remedy is to exclude Playwright from the upgrade and use the pre-installed packages. Python tests should run under `python3`, the interpreter for which the Python package is installed. This setup belongs to `cloud` environments; self-hosted sandboxes depend on what your worker provides.